Investigating threats, processing requests and preparing reports are among the tasks that Claude can be put to once it is connected to the systems and data a company's teams depend on. Tines 3B, an enterprise AI platform on the Claude Marketplace, offers that connection. Its listing describes the capability under the heading "Put AI to work across your business."